`source` in a List Effective Spend Limits row is the scope the spend limit was inherited from, and a `source` of type `user` marks the member's own per-user limit. The example response of this Claude API endpoint (`GET /v1/organizations/spend_limits/effective`, Claude Enterprise organizations only, not Claude Console) gives `scope` and `source` the same value:

```json
"scope": {
  "type": "user",
  "user_id": "user_01WxYzAbCdEfGhJkMnPqRsTu"
},
"source": {
  "type": "user",
  "user_id": "user_01WxYzAbCdEfGhJkMnPqRsTu"
}
```